**Primary key version and domain restricted sharing on Google Cloud KMS**

The primary version of a Google Cloud KMS key must be enabled for the key to pass verification as an Anthropic customer-managed encryption key (CMEK). A disabled or destroyed key version makes the check fail. Domain restricted sharing, a Google Cloud organization policy, is an independent cause: it blocks the grant to Anthropic's service account, and verification keeps failing until you add an exception to the policy.